**How often transcripts reach an external store in the Python Agent SDK**

Transcript entries mirrored to an external backend through `session_store` are written once per turn by default, or when the buffer fills up. An app that wants them sent more often can have a background flush start after each frame. The choice between these is the `session_store_flush` option of `ClaudeAgentOptions`: `"batched"` gives the per-turn default, and `"eager"` gives the per-frame behavior. Without a `session_store`, neither value has any effect.

```python
per_turn = ClaudeAgentOptions(session_store=store, session_store_flush="batched")
per_frame = ClaudeAgentOptions(session_store=store, session_store_flush="eager")
```